The `container` ID is what ties a resumed `pause_turn` request to the files that code execution created earlier. `pause_turn` is the Claude API stop reason for a server-side tool loop that reached its iteration limit. If the resume request in a manual loop leaves out `container`, the turn continues in a new container, and files written before the pause are gone.